Trading comparables, or "trading comps," is one of the valuation methods covered in `valuation-methodologies.md`, a reference file of the initiating-coverage skill in the equity-research plugin of Anthropic's anthropics/financial-services GitHub repository. The method values a company by how the public markets value similar companies, so its result reflects current market sentiment and relative valuation. The file lays it out in six steps: select comparable companies, gather financial information, calculate valuation multiples, analyze and select multiples, apply multiples to the target company, and select the appropriate multiple.